Sanofi describes Claude, paired with the company's internal knowledge libraries, as integral to its AI-driven transformation. According to Sanofi's statement on Anthropic's life sciences page, the majority of its employees ("Sanofians") use Claude daily within the internal Concierge app. The company says it is seeing significant efficiency gains across the value chain by optimizing its processes, and that the enterprise-wide deployment has enhanced how its teams work.